A reading of about 4K in `input_tokens`, from a Claude agent that has been running for hours, is not evidence of lost context. In the Claude API `usage` object that field excludes cached tokens, and the rest of the agent's prompt was served from the prompt cache. Summing `input_tokens`, `cache_creation_input_tokens` and `cache_read_input_tokens` shows the true prompt size, so the sum is the number to check instead of the single field.